**Using the Tier dropdown to unassign and restore an Enterprise seat**

The **Tier** dropdown in Organization settings > Members controls whether a member of a Claude Enterprise organization holds a seat. On plans that use the current single Enterprise seat, unassigning works like this:

1. Open Organization settings > Members.
2. Locate the member to unassign.
3. Click the dropdown under **Tier**.
4. Choose "No seat assigned."

Restoring access follows the same path, with "Enterprise seat" chosen in the last step.